A restaurant owner named Giorgos has Claude Code maintain his seasonal menu as an artifact. After a publish was turned away for a newer version, Claude tried once more, and then went quiet with this on screen:

```text
Not published: Claude sent the same content again after a newer version of the artifact turned it away. The artifact hasn't changed since, so publishing it once more should go through.
```

Giorgos considers starting over, but one short request covers it. When this Claude Code message ends with `should go through` and Claude has stopped, ask Claude to publish again. That holds for the `sent its changes again over the same file` wording too. The ending is what to check, since a line that closes with `Claude needs to work from that newer version first` calls for fetching the current version and merging before publishing.